A coding agent drafted the "Pay with your company's Claude account" handler for a survey-analysis dashboard. It wraps the first call in a catch-all that logs any error and then forwards the browser regardless.

The dashboard is adding Linked billing, in beta on the Claude API, where a customer approves your OAuth app once so that your back end can bill requests to their Claude organization. The approval flow starts from the pushed authorization request, and the browser redirect comes after it. The rule is short: when the pushed authorization request fails, do not redirect the browser.

Rewrite the handler so that the redirect sits only on the success path, and give the coding agent the same rule in its instructions. Try the flow with a test customer, a second Claude organization of your own, before publishing the app for real customers.